`case_intake_assessment` is one of three tools in Courtroom5, a plugin in the Claude marketplace that offers civil legal guidance for self-represented litigants. The Courtroom5 listing describes the tool as a case intake assessment that identifies viable claims and first steps. Like the plugin's other two tools, it is described as jurisdiction-aware.